The `leave-tracker` skill in Anthropic's employment-legal plugin describes itself as "not a status board." Its job is to tell the attorney what needs to be done about open employee leaves and to explain why. Alerts are reserved for leaves that require action. Any leave that is clean, meaning it calls for no action, receives a summary of just one line, so the report concentrates on the items that need a response.